**Glossary: Access Transparency vocabulary on Claude Platform**

**Access Transparency.** A feature for eligible organizations that records human access by Anthropic personnel to covered content: prompts and responses sent through the Claude Messages API or Claude Code sessions, subject to feature and surface eligibility limits. Records arrive in the Compliance API Activity Feed.

**`anthropic_access`.** The event type for a human view of covered content. A safety classifier scoring your traffic writes no such event. One appears only if an Anthropic reviewer goes on to look at the content.

**`cmek_preserve`.** The event type for content that Anthropic keeps beyond the standard retention window, which happens rarely. It is written whichever way the preservation began, through a human reviewer or through an automated safety pipeline. Automated processing can initiate no other Access Transparency event.

**CMEK (customer-managed encryption keys).** Encryption of retained content under a key that the customer manages. Access Transparency works without CMEK, although attaching a customer-managed key can turn Access Transparency on.

**Preservation outside your key.** For a CMEK organization, safety preservation re-encrypts the specific content outside the customer's key so that an investigation can continue independent of that key. The move is reported as its own `cmek_preserve` event, on the feed that already carries `anthropic_access` events. All other retained content stays under the customer's key.

**Transparency log (beta).** A signed, append-only record of an organization's Access Transparency events. Events recorded after the log is created are also committed to it. An organization checks for alteration by verifying the log's inclusion and consistency proofs on infrastructure it runs itself.